**Guardrails back the non-promptable label**

Guardrails are what a product needs to enforce a limit on the instructions that Claude receives or the output that customers get. Non-promptable status, the label for a Claude offering that reliably limits instructions, output, or both, depends on that enforcement. A limit the product doesn't enforce doesn't count toward the classification, and a system prompt by itself isn't enough. An offering that leaves both sides open-ended for your own customers is promptable.